**Planning doc due Friday. Under "further improvements" for our complex Claude ticket-routing project, what options can I list?**

List three strategies to consider beyond standard prompt engineering techniques and guardrail implementation strategies, each tied to a common scenario:

- **Taxonomic classifier hierarchy**, for 20+ intent categories. Intents form a tree, with classifiers at each level routing tickets in a cascade. It can add latency, and Anthropic recommends Haiku, the fastest model, for it.
- **Vector-database example retrieval**, for highly variable tickets. A similarity search fetches the examples most relevant to each query.
- **Explicit edge-case handling**, for tickets you expect might be misclassified, such as implicit requests, emotional messages or several issues at once. The prompt gets instructions or examples for each case.

Present them as additions for complex scenarios, on top of the standard techniques.